**`addClientCodeToCallHistory` and `addClientCodeToCallLog`**

`addClientCodeToCallHistory` and `addClientCodeToCallLog` are the two Zoom Phone API operations that add a client code to a call record. They differ in HTTP method: the call history operation is a PATCH, and the call log operation is a PUT. Both paths end in `client_code` and both use the parameter `callLogId`, as listed in the Phone reference of the partner-built Zoom plugin in Anthropic's knowledge-work-plugins repository.

```
PATCH /phone/call_history/{callLogId}/client_code   addClientCodeToCallHistory
PUT   /phone/call_logs/{callLogId}/client_code      addClientCodeToCallLog
```